An extract-verify-finalize pipeline runs as one Claude Managed Agents (beta) multiagent session with three roles. The extractor, a fast agent (for example on Claude Haiku 5.5), writes one JSON file per input document. The verifier checks each of those files against the document it came from. The lead applies the corrections and writes the final table to `/mnt/session/outputs/`. Because the agents share a filesystem and not a conversation, every task states its input and output paths.